A directory sitting at a shell config path, where a shell's configuration file belongs, should be moved when certain Claude Code commands stop responding. Two symptoms lead to this fix. One is silence: `claude doctor` hangs and prints nothing. The other is a stall after the line `Checking for updates`, which comes from `claude update`.